# Per-server keys for managed MCP servers in Claude Desktop

In a third-party (3P) deployment of Claude Desktop, administrators provide MCP servers, which people see as connectors, through `managedMcpServers` entries. Version 4.29.0 (2026-10-27) added four keys that tune a single entry. They differ in which kinds of entry accept them.

| Key | Entry kinds |
|---|---|
| `defaultState` | remote |
| `oauth.omitResource` | remote |
| `toolTimeoutSec` | local, remote |
| `platformOverrides` | local, remote, web search |

**`defaultState`** made a connector opt-in. With the value `off`, the connector is provided but joins nobody's sessions until that person turns it on under Connectors in the + menu. Applying `off` to a connector that is already in use switches it off for everyone who has not switched it on.

**`oauth.omitResource`** addressed identity providers that reject the OAuth `resource` parameter. Microsoft Entra ID can do this, with error AADSTS9010010. The key has three prerequisites: `oauth.clientId`, an API `oauth.scope`, and exactly one sign-in server. Without them, the server is not loaded.

**`toolTimeoutSec`** gave one server its own time limit. The value is the number of seconds a tool call to that server may run, from 5 to 3,600, and it replaces `mcpToolTimeoutSec` for that server alone.

**`platformOverrides`** let a single configuration serve a mixed fleet. A server can have a different command, arguments, environment or helper on Windows, macOS and Linux. An error here is not confined to its own platform: an invalid value under any one of the three drops the server on every device.